A client that loses its connection to a Claude Managed Agents session and reconnects can find a hole in the events it received. An httpx read timeout or a brief network failure is enough to cause one. Reconnecting picks up from the present moment, and events from the disconnected interval are not sent again over the stream. This behavior comes from the design of the Server-Sent Events (SSE) endpoint `GET /v1/sessions/{id}/events/stream`, which does not replay.